An organization on the Claude Enterprise plan can control several parts of a conversation separately through custom roles. Chatting in the web, desktop, and mobile apps depends on the Chat capability. Running code and producing files within a conversation falls under Code execution and file creation. Using memory from one conversation to another needs Memory, while searching the web during a conversation needs Web search.